A medicinal chemist's compounds do nothing to the protein they were designed for, and his team is debating whether to shelve the series. He wants a precedent for broadening the work instead.

The Adversity Response Planning skill in Anthropic's Bio-Research plugin cites PROTAC discovery as a historical example. In the skill's account, the original plan was to create molecules that degrade a specific kinase. The crisis came when they didn't work for the intended target. The upgrade was to test them systematically across the kinome, the full set of kinases. That work mapped the degradable kinome and showed that target engagement does not equal degradation. The skill judges the outcome more influential than if the original plan had succeeded. The chemist can bring the pattern to his team: failure on one target became a systematic survey of many.